What should identify each entry in a file of per-channel Claude settings? A developer at a car rental franchise started with channel names such as "airport-desk" and now needs a key that the sync can search on.

For a Claude Tag configuration in version control, use Slack's own IDs. The Claude Tag API (beta, Claude Enterprise organizations only) filters channels by them, as in this Python call with the Enterprise Admin API key in `ANTHROPIC_API_KEY`:

```python
import anthropic

client = anthropic.Anthropic()

page = client.beta.organization.claude_tag.slack_channels.list(
    slack_workspace_id="T01ABCD2EFG",
    slack_channel_id="C05HJKL6MNP",
)

for channel in page.data:
    print(channel.id)
```

The returned ID starts with `slch_` and is the one that updates take. When the list comes back empty, set up the channel to give it an ID. In a Slack Enterprise Grid, look under the Grid's ID first. Missing channels get set up before the sync compares any settings.